AncestralFire, a genealogy plugin in the Claude marketplace, offers three ways to begin, according to its listing. Users can start free right in chat by naming 1–2 grandparents, and the listing says this route needs "zero external accounts." Alternatively, a user can bring a GEDCOM file or, optionally, a FamilySearch tree as the starting material.